Do the other agents have to stop when one of them fails? In Claude Managed Agents (beta) they do not: they continue while the server, in most cases though not all, gives the failed agent a single further attempt on a fresh thread. A second failure passes the decision to the workflow, the program the session's agent wrote to coordinate them. It can deal with the failure itself or let the failure end the workflow run.